The Mercado Pago plugin for Claude Code has a hybrid architecture, according to the longer description in its Claude marketplace listing. The design has two parts: 13 skills provide what the listing calls "stable integration intelligence", and MCP (the Model Context Protocol) provides live API data. The figure of 13 belongs to this longer description; the short description in the same listing speaks of one agent routing to four skills.